Mintlify's always-on agent handles automatic docs updates for companies that keep their documentation on the Mintlify knowledge platform. As described in Mintlify's Claude Marketplace listing, the agent connects to the customer's code and to the context around that code. When something changes, it drafts updates to the docs and opens a pull request, a proposed change that the customer then reviews. Claude powers this agent.